Sending requests to Claude Fable 5.2 without choosing any cost-versus-intelligence level, the developer of a comic-book reader app wonders which of Anthropic's SWE-bench Pro results describes her setup. That level is called effort, and on the Messages API Claude Fable 5.2 defaults to `high`. The `high` result is the relevant one.

Two qualifications belong with it. Anthropic ran Claude Fable 5.2 once at `high` and once at `low`, so neither figure is an average. The `high` score also carries one unusual failure: a safety monitor in the evaluation environment stopped an attempt before it finished, and the attempt was counted as failed although the changes made by then passed the tests. With that attempt left out, `high` would come to 96.5%.

She should quote 96.5% only with that condition attached, and confirm the model's performance on the app's own tasks.